**Q: I manage the firewall. After developers updated Claude Code, our JA4 rules stopped matching some of its traffic. Should I replace the old fingerprint with the new one?**

Add the new one, but keep the old one too. JA4 is a fingerprint derived from a client's TLS handshake. Claude Code 2.1.359 (January 5, 2027) removed ML-DSA-44 from its TLS handshakes with most non-Anthropic servers, and that changed the JA4 fingerprint for those connections. The removal was described for most non-Anthropic servers, not for every connection. The guidance for JA4 firewall rules was to add the new fingerprint and leave the old fingerprint in place, so your rules should end up allowing both.